# Following a streamed Claude API request through its points of failure

A streamed request can break at several moments, and each moment maps to a different class in the Claude SDKs. This walkthrough follows a TypeScript call and notes the Python and C# names along the way.

**Moment 1: no response has arrived and the connection fails.** TypeScript and Python code catch `APIConnectionError`. C# code catches `AnthropicIOException`.

**Moment 2: the SDK stops waiting.** This is a client timeout. TypeScript names it `APIConnectionTimeoutError` and Python names it `APITimeoutError`, and in both languages `APIConnectionError` includes it. C# surfaces .NET's `TaskCanceledException` from `System.Threading.Tasks`.

**Moment 3: the stream is open and the API sends an error event.** This can happen after a 200 response, and the SDK does not retry it. Catch `APIError` in TypeScript, `APIStatusError` in Python, and `AnthropicSseException` in C#. C# reserves `AnthropicApiException` for error responses and offers `AnthropicServiceException` for error responses and stream events together.

**Moment 4: the connection is lost mid-stream.** The TypeScript result depends on how the stream began. With `client.messages.stream()` it is `AnthropicError`, but with `stream: true` it is the runtime's own error, for example `TypeError`. Python code catches `httpx2.TransportError`, for a drop or a stall, where `httpx2` is the SDK's HTTP library. C# code catches `IOException` from `System.IO`.

**What one broad handler covers**

| Catch-all | Moment 1 | Moment 2 | Moment 3 | Moment 4 |
| --- | --- | --- | --- | --- |
| `APIError` (TypeScript, Python) | Yes | Yes | Yes | No |
| `AnthropicException` (C#) | Yes | No | Yes | No |

Both catch-all classes also take ordinary error responses.